**The "Quick search" section in an Agent Skill**

"Quick search" is an optional section in the `SKILL.md` main file of a domain-organized Agent Skill, one that keeps a separate reference file for each subject area. It lists grep commands for finding specific metrics in those files. The BigQuery example Skill writes it this way:

````markdown
## Quick search

Find specific metrics using grep:

```bash
grep -i "revenue" reference/finance.md
grep -i "pipeline" reference/sales.md
grep -i "api usage" reference/product.md
```
````